# Message Batches API status, models and platforms

The Message Batches API, Claude Platform's feature for processing many Messages requests asynchronously, has stable status. All active Claude models support it. The feature is available, as stable, on three platforms: the Claude API, Claude Platform on AWS, and Claude Models on Google Cloud (Anthropic managed).